Claude 3D Builds, the artifact type for designing physical objects with Claude, does not require a 3D printer. Claude can also help build a design with other materials, including printable templates. A request can say so directly, for example by asking for a low bookshelf and mentioning a saw and a drill as the available tools. The feature is in beta on Pro, Max, and Ultra plans.